Deleting a reports folder with `rm -rf /workspace/reports` is a command that the Claude Managed Agents server can refuse when `bash` uses the `auto` permission policy. The agent then receives an error tool result and the session keeps running. To confirm that the refusal was a risk judgment, check these two fields of the `agent.tool_use` event:

```json
{
  "evaluated_permission": "deny",
  "evaluation": {
    "type": "auto",
    "evaluated_permission": { "type": "deny", "reason_code": "high_risk" }
  }
}
```

A nested `"deny"` with `reason_code: "high_risk"` means that the server evaluated the call as high-risk and denied it.